**Can I turn off my company's CLAUDE.md instructions in Claude Code?**

No. That file is the managed policy CLAUDE.md, the org-level instructions file controlled by your organization's platform team. You cannot exclude it, which means org policy is always in play when you use Claude Code.

Managed policy is one of four locations where CLAUDE.md can live. The others are user, for your personal preferences across projects; project, for the file your team shares in the repo; and local, for your git-ignored notes on one repository. Claude loads all four at launch, and they stack without anything being dropped. Writing your own user, project or local CLAUDE.md therefore adds to what Claude reads, while the managed policy file still loads with it.